A company with several Claude organizations under one parent may hold an existing Admin API key that reads all of them. A new key made in claude.ai won't match that reach, because it is for its own organization only. To get one replacement with cross-organization access, create it on the API keys page of admin.claude.com. That requires a parent organization that includes a Claude Enterprise organization and is enrolled in Centralized Management. Without both, each organization needs its own key. This is the process for keys under Centralized Management.